**Q: I keep going back and forth on whether to leave Claude Code on a big model all day. How should I think about model size and cost?**

Match the model to the work. Lydia Hallie's August 14, 2026 Claude Code article explains that a bigger model does more work on both input tokens (what the model reads) and output tokens (what it writes), and that every other cost it covers gets multiplied by the model's price. Her advice is to use a larger model when the problem is genuinely hard or ambiguous and a smaller one when the work is routine. For more depth, she points to Anthropic's separate piece "Choosing a Claude model and effort level in Claude Code."